**The `.page` container in Claude for Manufacturing artifacts**

`.page` is the container class defined in the artifact style guide of the Claude for Manufacturing plugin (`shared/artifact-style.md`). It is a flex column that places `1.25rem` of gap between its children, caps its width at `900px`, uses `margin: 0 auto`, and applies `padding: 2rem 1.5rem`. The gap matches the guide's rule that content panels stack with `gap` rather than margin.

```css
.page {
  display: flex;
  flex-direction: column;
  gap: 1.25rem;
  max-width: 900px;
  margin: 0 auto;
  padding: 2rem 1.5rem;
}
```